An engineer at a freight-booking company scripts workspace setup so that each workspace's safety records land in the company's own Amazon S3 bucket. Her request sets only the storage field and fails with `human_review_on_with_external_storage`.

She is using customer-owned storage, part of Enterprise Frontier Safeguards (EFS, in beta), which keeps a workspace's Sealed Safety Data in your bucket. The code means Anthropic Human Review is still on. EFS needs it off, and in the Admin API an attach alone doesn't turn it off. Set `human_review` to type `disabled` in the same request, as in this Python SDK call:

```python
client = anthropic.Anthropic()

workspace = client.beta.organization.workspaces.update(
    "wrkspc_01JwQvzr7rXLA5AGx3HKfFUJ",
    inference_data_privacy={
        "safeguards_storage": {
            "type": "external",
            "external_storage_id": "estrg_01SDCCSbTxrXDpWc1phhtcfK",
        },
        "human_review": {"type": "disabled"},
    },
    betas=["efs-2026-10-01"],
)
```

With Anthropic Human Review off, her own team reviews the workspace's Safety Cases.